Interns at a board-game publisher should be able to shelve old agent setups, and only the lead engineer should be able to erase them. The team's current workaround is a sticky note asking people to be careful.

IAM can enforce this on Claude Platform on AWS, because archiving and deleting are separate actions. Claude Managed Agents environments, vaults and memory stores share one route pattern under `/v1/environments`, `/v1/vaults` and `/v1/memory_stores`:

```text
POST   collection       Create
GET    collection       List
GET    /{id}            Get
POST   /{id}            Update
POST   /{id}/archive    Archive
DELETE /{id}            Delete
```

Action names combine the verb with the resource, giving `CreateEnvironment`, `ListVaults`, `ArchiveMemoryStore` and `DeleteVault`, among others. The interns' role gets `ArchiveEnvironment`, `ArchiveVault` and `ArchiveMemoryStore`. The lead's role alone gets `DeleteEnvironment`, `DeleteVault` and `DeleteMemoryStore`.